Yuki, a support-tooling developer, plans to connect her agent to a database, a browser and several APIs through MCP servers, which link an agent to external services. She fears that describing all those tools will fill every request, and she considers toggling servers on and off by hand.

By default, the Claude Agent SDK (Python and TypeScript) handles this for her. Definitions of core built-in tools such as Bash, Read and Edit are sent in every request. MCP tools and the other built-in tools load on demand, because tool search defers them by default. Tool search finds and loads tools dynamically instead of preloading all of them.

There is an exception: in certain tool search configuration cases, every tool schema loads upfront. If Yuki's context window starts out unexpectedly full, her tool search configuration is something to check.